Some members of a Claude Enterprise organization may find new conversations opening at a lower effort level than the default their admin configured. In that case they are starting at the top level permitted to them, because the default exceeds a limit that covers them. Those limits are the effort caps: one set by the organization per model, and possibly another from the member's custom role. Inside them, the member can still adjust effort per conversation.